**Every model keeps one seat in the screening**

Even when space is short, a Claude API latency experiment does not drop a model entirely from its opening round: the model's default settings stay in. What gets postponed is decided by measurement, starting with the model, effort and thinking combinations that showed the highest cost and seconds per task, and published prices play no part in the choice. This is how a measured latency search handles a quick first pass too small for its full grid of configurations.